**Q: New to ASM here. If one run contains lots of separate readings, how does the instrument-data-to-allotrope skill expect them to be nested, and where does the sample info for each one go?**

Individual measurements are entries in an array called `measurement-document[]`. According to the Field Classification Guide in the instrument-data-to-allotrope skill of Anthropic's bio-research plugin, that array sits inside the `measurement-aggregate-document` of the Allotrope Simple Model (ASM) hierarchy, alongside `measurement-time` and any aggregate-level metadata.

Each measurement document holds three kinds of content: a `sample-document` for what was measured, a `device-control-aggregate-document` for the instrument settings used, and the measurement fields themselves. Sample information is therefore nested inside the individual measurement document. The `measurement-aggregate-document` is in turn part of a `<technique>-document`, the entry for one run or sequence.